Someone browsing Zoom's Meeting SDK Android documentation can run into two path variants, `add-features` sections and `custom-ui/default-ui` sections, because the docs hold both legacy and current layouts. This drift is recorded in the Android versioning and compatibility reference that ships with the Meeting SDK skill of the Zoom plugin for Claude, located under `partner-built/zoom-plugin` in anthropics/knowledge-work-plugins.